**Live docs and browser testing for Claude Code**

A project built on popular libraries like React or Express can use live documentation lookup, and the MCP server suggested for that is context7. A frontend whose UI needs testing calls for browser automation, and there the suggestion is the Playwright MCP server. Each pick depends on its signal being present in the codebase. Both pairings are in the MCP server table of `claude-automation-recommender`, the skill in the claude-code-setup plugin in anthropics/claude-plugins-official.